Long jobs became easier for Claude to see through on December 16, 2026. Hitting the two-hour limit in a cloud, `-p` or Agent SDK session now left Claude able to continue waiting or to pick the job back up. A stop caused by low memory could be followed by a restart, again for waiting on something or resuming a job. Claude Code 2.1.349 delivered both as improvements to how background commands are handled.